**New to this: what's the difference between `autoPort: true` and `autoPort: false` for Claude Desktop previews?**

Both values answer one question: what should happen when the port your server prefers is already taken? The field goes in a server's entry in `.claude/launch.json`, the file that configures preview servers in the Claude Desktop Code tab.

With `"autoPort": true`, Claude looks for a free port and uses it automatically, which suits most dev servers. With `"autoPort": false`, Claude fails with an error and does not move the server. Pick `false` when the server has to be on one specific port, as with OAuth callbacks or CORS allowlists. For a move to work, have the server read its port from the `PORT` environment variable.